Workspace switching in the Claude Console uses the workspace picker in the sidebar. To reach the picker, first open a page that belongs to a workspace. The Files page at `platform.claude.com/files` is one such page. From there, choose the workspace you want, for example to go from a development workspace to a production one.